A medical writer new to trial documents has typed an introductory paragraph about the test drug directly beneath the main heading of the chapter on treatment, and a colleague marks it for removal. The reason is in the NIH/FDA protocol template that Anthropic's Clinical Trial Protocol skill includes as `FDA-Clinical-Protocol-Template.md`. Section 6, "Study Intervention," covers the intervention being tested for safety and effectiveness and any control product used in the trial, but that description belongs in its subsections. Both Section 6 and Section 6.1, "Study Intervention(s) Administration," carry the same instruction: "No text is to be entered in this section; rather it should be included under the relevant subheadings below." The writer leaves those two headings bare and moves the paragraph down to a subheading such as 6.1.1, Study Intervention Description.